Dele is on call when Claude Code sessions in his company's self-hosted environment stop starting. He didn't build the system. He knows only that a separate VM sits between the runners, which run the sessions, and the hosts that sessions call.

That VM runs the self-hosted Agent Proxy (public beta). Updating and troubleshooting a running proxy involves new versions, the Agent Proxy key, the serving certificate authority (CA), rollbacks, health checks, and error messages.

Dele starts with error messages. Sessions don't start while the proxy is stopped, unless the runner sets `SELF_HOSTED_RUNNER_SKIP_AGENT_PROXY_CHECK=1`. In that failure, the runner's log or the session's error contains `the self-hosted agent proxy at`, so he searches a runner's VM:

```bash
sudo journalctl -u claude-runner --since '5 minutes ago' | grep 'the self-hosted agent proxy at'
```

He then moves to health checks: a correctly set up proxy passes `doctor`, apart from its update-host line in a pod.